**We have a generic "prune blank values" step on everything our middleware returns. Could it hurt callers who run multi-turn chats on Claude Sonnet 5.6?**

It could, if it deletes thinking blocks that have empty text. Such a block is complete: its `signature` holds the reasoning in encrypted form. On Claude Sonnet 5.6 and other models with preserved thinking, the caller is meant to send back each response's whole `content` array, in order, with those empty-text blocks included. A caller can't return a block that your middleware never delivered.

Exempt Claude API thinking blocks from the pruning step so that they arrive at the caller as the API produced them. Serializers, filters and stream parsers can all break this round trip, so check those too.